Ingrid leads an engineering team at a manufacturing company and holds the Admin role in its Claude Console organization. She tried to close the organization and got a message about contacting the Support team. She tried again the next morning in case it was a glitch.

The message is not a glitch. Some Claude Console organizations cannot be deleted through the self-service pathway, which is the route where a Console Admin deletes the organization from platform.claude.com/settings/organization. When that applies, it is noted at the moment the Admin tries to delete the organization.

Ingrid's next step is to contact Anthropic's Support team to have the organization deleted. Deletion affects all users in the organization, so she should make sure they are notified and back up any necessary data first. This message differs from the outstanding-balance prompt, which routes the Admin to the Billing page instead.